**Questions from MCP host and client developers about filesystem semantics**

The Filesystems Working Group of the Model Context Protocol (MCP) is working to align Resources, the primitive that addresses content by URI, with filesystem semantics. These answers describe what its charter plans.

*My host writes resources to a sandboxed disk for the model. Will the group dictate how?*
No. It standardizes the wire format between client and server. Sandbox and local-disk semantics on the host side fall outside its scope, and materializing resources into a filesystem for the model stays with the host.

*Will it define who may write or delete?*
Authorization policy for filesystem operations is out of scope. The group goes only as far as stating where the existing MCP authorization specification applies.

*Do resource templates already give me search?*
They describe the URIs a server accepts. The group will investigate something beyond that: search and glob matching that the server evaluates, which would spare a client from listing and reading every resource to locate content.

*Could I fetch many resources in one round trip?*
Bulk reads of several URIs in a single request are under investigation, as part of deciding which filesystem read semantics fit MCP. Whether a `seek` operation is supportable is being examined in the same item.

*How will my cache relate to writes?*
The group plans to specify this. Its change notification and caching item covers the interaction of filesystem operations with four things: `notifications/resources/updated`, the time-to-live field `ttlMs`, the cache scope field `cacheScope`, and the `lastModified` annotation.